**Collecting content, then writing a file**

Several Python examples in REFERENCE.md, the advanced reference of the pdf skill in Anthropic's anthropics/skills repository, share a shape: content is gathered first and written to disk in one final step.

With pypdf, a `PdfReader` supplies pages and a `PdfWriter` gathers them through `add_page`. Cropping is the smallest case. The four edges of the page's `mediabox` are set in points, and the page goes to a new file:

```python
from pypdf import PdfWriter, PdfReader

reader = PdfReader("input.pdf")
writer = PdfWriter()

page = reader.pages[0]
page.mediabox.left = 50
page.mediabox.bottom = 50
page.mediabox.right = 550
page.mediabox.top = 750

writer.add_page(page)
with open("cropped.pdf", "wb") as output:
    writer.write(output)
```

Merging widens the pattern to many readers and one writer. The `'merge'` operation of the reference's `batch_process_pdfs` function adds every page of each input to a single `PdfWriter` and saves `batch_merged.pdf`. Its `'extract_text'` operation gathers a string instead, concatenating `page.extract_text()` results and writing UTF-8 to a matching `.txt` file.

Chunking reverses the merge, with one reader and many writers. In `process_large_pdf(pdf_path, chunk_size=10)`, each group of pages gets a fresh `PdfWriter` and is saved as `chunk_{start_idx//chunk_size}.pdf`, where `start_idx` is the index of the group's first page.

For a new document, reportlab's platypus layer collects items in a plain list and writes them with `build`:

```python
from reportlab.platypus import SimpleDocTemplate, Table, Paragraph
from reportlab.lib.styles import getSampleStyleSheet

data = [['Product', 'Q1'], ['Widgets', '120']]

doc = SimpleDocTemplate("report.pdf")
elements = []
styles = getSampleStyleSheet()
elements.append(Paragraph("Quarterly Sales Report", styles['Title']))
elements.append(Table(data))
doc.build(elements)
```

Here the title paragraph and the table, made from a list of rows, are the collected content.